A developer who wants to reword an agent's prompt mid-session, without discarding any of the model's thinking, needs two Claude API requests in a fixed order. The first summarizes every message, leaving nothing behind the summary. The second carries the revised `system` or `tools`. Making the revision while unsummarized turns remain could invalidate their thinking, which is the only consequence, and the exception is a `defer_loading: true` tool not yet referenced anywhere. The summarizing step is on-demand compaction (beta `compact-2026-09-04`), requested with this field:

```json
"compaction": {"type": "summarize"}
```